**Why is my laptop suddenly running Terraform as an org admin?** Yesterday I did a one-off `ant auth login --profile admin --scope org:admin`. Today the Anthropic provider still seems to use that login, though I never exported anything.

That's how logins behave. Each `ant auth login` makes the profile it signed in to the active one, and the Anthropic Terraform provider finds the active profile with no environment variable. Your admin login therefore stays in effect until you change it. Go back to your usual profile with:

```sh
ant profile activate default
```

If the provider still uses an unexpected Claude API credential afterward, look for a variable that comes earlier in the credential lookup order, such as `ANTHROPIC_API_KEY`. A variable like that wins over a login, so unset it.